A museum audio guide team is choosing the model for its new visitor Q&A feature and wants to know which candidates can use the company's reserved, front-of-the-line capacity. That capacity is Priority Tier, one of the Claude API's service tiers, and service tiers cover select models only. With the Messages API, seven qualify: Claude Fable 5, Claude Opus 4.8, Claude Opus 4.7, Claude Opus 4.6, Claude Opus 4.5, Claude Sonnet 4.6 and Claude Haiku 4.5. A candidate outside that list can be crossed off. Appearing on the list is not enough, though, because a Priority Tier commitment names one specific model version, so the team should also check which version its contract covers. Service tiers are legacy, and commitments can no longer be bought; an existing one remains usable through its contract end date.